# Obtaining or rotating a tunnel's token in Python

A `BetaTunnelToken` is the object that the Anthropic Python SDK hands back from its two beta tunnel token operations. Revealing the token is a POST request rather than a GET, sent to /v1/tunnels/{tunnel_id}/reveal_token. Rotating it is also a POST, sent to /v1/tunnels/{tunnel_id}/rotate_token. Each operation needs the tunnel's ID. The method for rotation is `client.beta.tunnels.rotate_token(tunnel_id, **params)`, and the method for revealing is `client.beta.tunnels.reveal_token(tunnel_id)`.

```python
tunnels = client.beta.tunnels   # client is the SDK client
tunnels.rotate_token(tunnel_id, **params)   # BetaTunnelToken
tunnels.reveal_token(tunnel_id)             # BetaTunnelToken
```